Fewer model calls and less time per task is the result Anthropic attributes to multi-action turns, in which Claude performs several actions in one turn rather than a single action for each call. This change arrived on the Claude Platform with the updated computer use tool at general availability. The tool is used for agents that operate software by clicking, typing, and scrolling based on screenshots.